**Q: New to Claude Code artifacts. Once Claude publishes one, can anybody with the URL see it?**

Not at first. An artifact is a live web page that Claude Code publishes to claude.ai, and a new one starts private. That holds whether it came from your own session or from a cloud scheduled task.

When you want someone else to see it, open the artifact in your browser and use the **Share** control in the page header. Who you can share with depends on your plan. Sharing within your organization or through a shared folder is for Team and Enterprise plans, and on those plans an Owner controls public sharing.